Dr. Okafor directs a nonprofit community clinic and wants staff to get Claude's help with patient records. He's comparing plans and needs to know which one permits that. A clinic, a health plan, or an organization that handles health records for one needs a Business Associate Agreement (BAA) with Anthropic before putting protected health information (PHI) into Claude. The BAA is available with the HIPAA-ready configuration on Claude Enterprise plans. It isn't available on the Team plan. For work involving patient records, the clinic therefore needs Enterprise with the HIPAA-ready configuration and a BAA in place, and Dr. Okafor can contact Anthropic's sales team about Enterprise. Until then, PHI stays out of Claude.